**How the API treats thinking blocks when the model changes**

Thinking blocks hold a model's reasoning inside a conversation's history, and not every model can read every block. If a router, rollback or fallback sends a conversation to Claude Sonnet 5.6, or away from it, the Messages API sorts this out: any thinking block that the target model can't read is dropped, and no charge is made for it. The application's part stays the same as before the move, which is to keep sending the full history with each request.